**Q: How do I get a before-and-after input size for a Claude API request that includes server tools? I was planning to use token counting like I do everywhere else.**

That plan won't work here: the token-counting endpoint rejects server tools, and tool search falls under that restriction. Send the real request to the model instead, with the output limit set to a single token:

```json
"max_tokens": 1
```

Then read the billed input tokens from that call's usage. Run it once for the old configuration and once for the new one to get your comparison. Each run is an actual model call, so it is paid, even though the output is tiny. Get approval for that spend the way you would for any other measurement run.